**Worked example: estimating cost and lifespan for a recipe-photo feature on Claude Sonnet 5.6**

A cooking site wants to read photos of handwritten recipes, some in Italian and some in Korean, and return typed versions. Image processing and multilingual tasks are both areas where current Claude models excel, along with reasoning, coding, long-context handling and honesty. The team picks Claude Sonnet 5.6 (`claude-sonnet-5-6`), which accepts text and image input and produces text output.

*Step 1: try the prompt.* Before any integration work, a developer drafts the transcription instructions in the Claude Console at platform.claude.com, which lets you craft and test prompts in a browser.

*Step 2: estimate the base cost.* Claude Sonnet 5.6 costs $2 per million input tokens and $10 per million output tokens. Assume 10,000 requests a month, each using 2,000 input tokens and 300 output tokens.

- Input: 20 million tokens × $2 per million = $40
- Output: 3 million tokens × $10 per million = $30
- Total at base rates: $70 a month

*Step 3: refine the estimate.* Base token prices are only part of the picture. Claude Platform pricing also has batch discounts and prompt caching rates, and the Pricing page in the Claude Platform docs lists the complete figures. The team checks there before settling the budget.

*Step 4: plan for retirement.* Claude Sonnet 5.6 will be retired no sooner than December 21, 2027. Anthropic keeps the lifecycle status and retirement commitment of every Claude model on the Model deprecations page, so the team adds that page to its maintenance checklist.